**Q: commercial-legal setup wants signed agreements. Don't have them handy. Options?**

You can skip them. The plugin's cold-start-interview skill (anthropics/claude-for-legal) calls these seed documents, and for seed documents and other uploads it has Claude offer three routes: paste the contents, share a file path, or say "skip for now." Claude is then supposed to actually wait for your choice. A skip isn't lost. In the skill's wording, "If you skip, I'll flag the gap in your practice profile so you can fill it later." The practice profile is the configuration file that the interview writes and the plugin's skills read.